**Worked example: customer-facing requests with Grain and Claude**

Two example prompts on the Claude marketplace listing for Grain, a meeting capture and transcription plugin, illustrate work with customers. The material behind them is what the listing calls an "AI Meeting Data Layer": the transcripts, notes and enriched context that Grain builds and that Claude uses to power the user's work.

*Request one: pricing objections.* The prompt reads, "Find and clip recent moments where customers pushed back on pricing to share with sales." It asks for particular moments inside meetings and names the sales team as the audience.

*Request two: account preparation.* The second prompt is, "Create a project for AcmeCo with every meeting we've had with them so I can prep for our QBR." A QBR is a quarterly business review, and AcmeCo is the sample client. Here the request gathers the full meeting history with one company into a project.

*The tools on offer.* Both prompts involve locating meeting content. Grain's search and retrieval tools are `search_persons`, `search_companies`, `search_meetings`, `search_recording_segments` and `citation_search`, along with the general `search` and `fetch`.

Grain also supplies tools for deals and for coaching. Its deal tools are `list_all_deals`, `list_open_deals` and `fetch_deal`, and its coaching tools are `list_coaching_feedback` and `fetch_meeting_coaching_feedback`. The listing presents prompts and tools separately and does not state which tools serve which prompt.